**Q: I want our finance system to drive Claude project tagging end to end: create the project, create the tag, assign the code. Doable by API?**

Only partly. For project tags (beta, Claude Enterprise plans), the Admin API can list your tags, add values to a tag's list, and set a project's tags. It can't create tags, archive values, or create projects, so an Owner creates the tag and the project must already exist. It also can't yet tag projects on the new version of projects.

Your Primary Owner creates the key in Organization settings > Organization > API, with the `read:project_tags` and `write:project_tags` scopes. The API is in beta, so paths and names may change.